Picture an audit script for a Claude Enterprise organization that prints each RBAC group's roles, its members and the role names. On API version `2026-10-21` of Anthropic's API, all three lookups change with no error raised. A group's roles, on create, list, retrieve and update, are in `role_ids` rather than `roles`. The group on a membership record, on list, add and remove, is `rbac_group_id` rather than `group_id`. A role's name, on list and retrieve, is `display_name` rather than `name`.